`Depth`, as the C# and Go SDKs spell it, is the `depth` field returned by `GET /v1/environments/{environment_id}/work/stats` in self-hosted Claude Managed Agents (beta). Its value is the number of work items that are waiting for a worker to claim them. Two operational jobs rely on it: sizing the worker fleet up or down, and firing an alert when a backlog forms.